**What the commerce-agents merchant agent files its memory under**

Stored facts need a key that says whose they are. For the reference merchant agent that Anthropic publishes in the anthropics/commerce-agents GitHub repository, the key is the merchant's identifier, `merchant_id`. A developer who wants to see where this keying happens should open the executor module, `merchant_agent/executor.py` (under `merchant-agent/core/`), and look for `memory_subject`.